**Where an SDK's Everything server was meant to live**

The Everything server in SEP-1730, the Model Context Protocol (MCP) SDK tiering proposal created 2025-10-29, is an example server that each SDK's maintainers implement from a spec so that the Conformance Test Client can be run against it. The proposal wanted it checked into that SDK's own repository. The stated reason was that it would then serve as an example for server implementers, in addition to its role as the target of simplified conformance tests.